**Is there a plugin for Claude that helps pick out presents? I never know what to buy people.**

Yes. The Claude marketplace lists a plugin called Gift Finder by Supraise, at claude.com/marketplace/plugins/gift-finder-by-supraise. Its listing describes its purpose as finding "the right gift for anyone." You supply two things: a description of the person you are shopping for and the budget you want to spend. In return, according to the listing, Gift Finder by Supraise gives you real products from major retailers. If you need something for a coworker who likes cooking, for example, you would describe that coworker, state your budget, and get products to consider.